A first or second-year analyst was the comparison used in September 2023 for an upcoming tool that could take basic instructions, generate Python code, work through errors, and output charts and tables. The comparison came from Aaron Linsky, CTO - AI/ML at the asset management firm Bridgewater Associates. Linsky was describing Bridgewater's Investment Analyst Assistant on Amazon Bedrock and said that Claude was the model behind it.